A boot warning naming `serve_to_desktop`, seen on a Claude apps gateway whose policies use the legacy `cli` key, means those Claude Code settings aren't reaching Claude Desktop's Code tab. You have two responses. To cover the Code tab, switch to the `code` key once users' machines meet the conditions for applying `code` settings there. To stay on `cli`, set `serve_to_desktop: false` beside `cli` in a policy, which silences the warning.